A tax-form preparation agent runs shell commands to merge PDFs that clients send in. Its network list is down to one company storage host, and the developer considers the security work finished.

One control is still missing. A Claude Managed Agents (beta) environment grants access by host, so any operation is possible against an allowed host, uploads included, and the sandbox can use a credential hidden in text the agent reads. An agent that keeps the `bash` tool therefore needs that tool's `permission_policy` set as well (Java and PHP: `permissionPolicy`; C# and Go: `PermissionPolicy`).

The general recommendation is `auto` on most tools, and `always_ask` on a tool whose changes outside the sandbox you cannot undo or that relayed end-user text alone should not trigger. Because client PDFs are untrusted input, a tool that runs commands should not be on `always_allow` for this agent.